**How to abandon an outcome and keep the session (Python)**

Sometimes a task turns out to be the wrong task. In Claude Managed Agents (beta), an outcome, which is a job graded against a rubric in a repeated work-and-revise loop, can be stopped without losing the session that ran it.

1. **Check for a budget pause.** If the session has stopped with `budget_reached`, an interrupt will be accepted and ignored, and the outcome will stay active. The remaining steps assume that the session is not in that state.

2. **Send `user.interrupt`.** This pauses the current outcome, gives it `result: "interrupted"` and leaves the session `idle`.

3. **Confirm the result.** You have two options. A client with an open event stream watches for `span.outcome_evaluation_end`. If the interrupt arrived before evaluation started, that event's `outcome_evaluation_start_id` is an empty string, so check it before using it as a lookup key. A client without a stream polls the session and reads `outcome_evaluations`:

```python
session = client.beta.sessions.retrieve(session.id)
for ev in session.outcome_evaluations:
    print(f"{ev.outcome_id}: {ev.result}")
```

Each line pairs an ID of the form `outc_01a...` with a result value. After a successful stop, look for `interrupted` beside the outcome that you abandoned.

4. **Choose the next move.** `interrupted` is a terminal result, and a session remains usable after any terminal result. Send a `user.message` to continue as a conversation, for example to ask what the agent had completed. Or send a new `user.define_outcome` with the corrected description and rubric.

Reusing the session has a practical benefit: history is retained across chained outcomes, so the replacement task runs in a session that still holds the earlier work's history.